If staying inside Amazon Bedrock's own ecosystem matters most to a project that uses Claude, Bedrock is the offering to choose. A project with a different priority, namely controlling access through AWS IAM and paying through AWS while keeping the complete Anthropic API surface, should go to Claude Platform on AWS. Its parity with the first-party API has a few per-feature exceptions. Since the two coexist, either remains a valid selection.